# Reference card: compaction versus text in a Python stream

Two kinds of content block can appear when a Claude Messages API response is streamed with threshold compaction on. Threshold compaction (beta `compact-2026-01-12`, edit `compact_20260112`) summarizes older context at a token threshold and puts the summary in a `compaction` block. That block needs different handling from ordinary text.

| | Compaction block | Text block |
| --- | --- | --- |
| `event.content_block.type` at `content_block_start` | `"compaction"` | `"text"` |
| `event.delta.type` | `"compaction_delta"` | `"text_delta"` |
| Field with the payload | `delta.content` | `delta.text` |
| Delivery | One delta with the complete summary | Incremental |

For the summary, the full sequence is three events: `content_block_start`, a single `content_block_delta`, and `content_block_stop`. No partial summary is sent in between. The start event tells you that compaction has begun, and the delta tells you that it is complete.

```python
with client.beta.messages.stream(
    betas=["compact-2026-01-12"],
    model="claude-opus-5-6",
    max_tokens=16000,
    messages=messages,
    context_management={"edits": [{"type": "compact_20260112"}]},
) as stream:
    for event in stream:
        if event.type == "content_block_start":
            if event.content_block.type == "compaction":
                print("Compaction started...")
        elif event.type == "content_block_delta":
            delta = event.delta
            if delta.type == "compaction_delta":
                print(f"Compaction complete: {len(delta.content or '')} chars")
            elif delta.type == "text_delta":
                print(delta.text, end="", flush=True)

    message = stream.get_final_message()
    messages.append({"role": "assistant", "content": message.content})
```

Three details are worth copying:

- The expression `delta.content or ''` falls back to an empty string, so `len()` always receives a string.
- The handler logs the summary's length and not its text. A summary can include confidential values, so it shouldn't be shown to end users.
- After the loop, `stream.get_final_message()` returns the accumulated message. Appending `message.content` as the assistant turn stores the `compaction` block along with the text.